**Q: I know that looping over a `list()` result in the Anthropic Python SDK walks all pages. I'm building an admin screen for Claude Message Batches with a "next" button, so I want one page at a time. What does the page object give me?**

It has three methods and two attributes for manual pagination. `has_next_page()` tells you whether more results follow, `get_next_page()` fetches them, and `next_page_info()` supplies information about the next page. The `data` attribute contains the items on the current page, and `last_id` is the cursor, the marker of your position in the list.

```python
first_page = client.messages.batches.list(limit=20)

for batch in first_page.data:
    print(batch.id, batch.processing_status)

print(first_page.last_id)  # the cursor

if first_page.has_next_page():
    second_page = first_page.get_next_page()
```

For your screen, render `first_page.data` and enable the button when `first_page.has_next_page()` is true.